**Monthly API credits in the Claude Console**

Monthly API credits for Claude Max, Ultra, and Team plans are shown in the Claude Console. All credits appear on the Billing page of the Console organization linked to the plan, each with its amount and expiry date. Usage of the API is never charged to the Claude plan itself.